A question like "Show me my sleep patterns over the past two weeks" needs health information, so it leads to a request for the relevant data categories if access hasn't been granted yet. Without both a question of that kind and the user's permission, activity, workout, vital sign, body measurement, sleep and nutrition data in Apple Health is not accessed. This rule applies to the health features in Claude for iOS, a beta for US users on Pro, Max, and Ultra plans. Access is read-only, and the insights are not medical guidance.